Thinking blocks are the parts of a Messages API response that hold Claude's reasoning, and under interleaved thinking they can appear between tool calls. They must go back to the API: send each response whole as the assistant message when returning the next `tool_result`. In the Anthropic Python SDK, where `response` is Claude's previous reply and `tool_use_id` identifies its tool call:

```python
messages = [
    {"role": "user", "content": "Will product MUG-7 sell out before a reorder lands?"},
    {"role": "assistant", "content": response.content},
    {"role": "user", "content": [
        {"type": "tool_result", "tool_use_id": tool_use_id, "content": "stock: 140"}
    ]},
]
```